**How To: Go From a Chart to a Recommendation in Another Language With Claude**

Suppose you have an image of a sales chart, you need to decide what it means, and the colleague who will read your conclusion works in German. Anthropic's Claude can help at each of the three stages.

1. **Have Claude describe the image.** Claude can interpret the content of images, which includes saying what a picture depicts. A request such as "Describe what this chart shows" lets you compare its reading with your own.

2. **Move from description to analysis.** Analyzing chart data is another kind of image task that Claude assists with. You might ask, "Which months show the largest change in this chart?"

3. **Test your interpretation.** Claude works well as a debate or brainstorming partner, so bounce your explanation off it: "I think the spring drop is seasonal. Give me different viewpoints on that." It can generate alternative positions for you to weigh, and you can keep conversing about any that seem plausible.

4. **Request a recommendation.** Providing recommendations is part of the same partner role. For example: "Given these explanations, what would you recommend we look into first?"

5. **Translate the conclusion.** Ask Claude to put your final paragraph into German. Apart from English, German is among the languages that Claude is especially good at, as are French and Portuguese. For any target language, bear in mind that Claude translates with varying degrees of success and that English remains its best language.